Caseworkers at a county office kept complaining to Priya, who manages their software, that Claude for Government asked them to log in again after long client meetings. One of them suspected a bug in the browser.

The behavior is intended. In Claude for Government, a session (one sign-in, in a browser or a Claude application) expires after a period of inactivity. Once that happens, the browser tab or the application prompts the person to sign in again. The length of the inactive period is not something each caseworker picks. The agency or organization controls it with the **Session idle timeout** setting. If the meetings routinely outlast the current period, the remedy is for the agency or organization to change **Session idle timeout**. Until then, the caseworkers sign in again when prompted.